Performance and safety details for Claude Sonnet 3.7 are available at https://www.anthropic.com/claude-3-7-sonnet-system-card. Anyone typing that link from memory should write the version number first and the model name after it, which gives the path `claude-3-7-sonnet-system-card`. The Model cards page of the Claude Platform documentation lists this document under the title Claude Sonnet 3.7 System Card.